**Got numbers for this "benchmarks are saturating" claim?**

Anthropic gives one pair in its article "How to evaluate new models." On a subset of SWE-bench Pro, Claude Opus 5.5 solved 89.9% of tasks and Claude Fable 5.2 solved 93%. Those figures apply to a subset of the benchmark, not the whole of it. Anthropic offers them as an example of advanced models starting to saturate many benchmarks, and adds that small gaps like this are sometimes due to infrastructure noise, not performance. Its broader point is that benchmark margins alone can't tell the whole story at today's capability levels.